**How do you register a full tool with the v1 MCP TypeScript SDK?**

The Node/TypeScript MCP Server Implementation Guide in the mcp-builder skill of Anthropic's anthropics/skills repository, which covers v1 of `@modelcontextprotocol/sdk`, uses a three-argument call: the tool name, a config object and an async handler. The config object holds `title`, `description`, `inputSchema` and `annotations`. The guide's sample is a made-up tool named `example_search_users`, shortened here:

```typescript
server.registerTool(
  "example_search_users",
  {
    title: "Search Example Users",
    description: `Search for users in the Example system by name, email, or team.`,
    inputSchema: UserSearchInputSchema,
    annotations: {
      readOnlyHint: true,
      destructiveHint: false,
      idempotentHint: true,
      openWorldHint: true
    }
  },
  async (params: UserSearchInput) => {
    // handler logic
  }
);
```

`UserSearchInputSchema` is a Zod schema and `UserSearchInput` is the type inferred from it. The guide is meant only for projects already on v1, and new servers should use the v2 guide.